**A teammate warned me that Git Credential Manager can hang a Claude Code self-hosted runner while it prepares the repo. Still true?**

That warning describes older versions. Before Claude Code v2.1.229, repository preparation on a self-hosted runner could hang on a Git Credential Manager prompt. The runner now sets `GCM_INTERACTIVE=never` for its built-in clone and fetch, which keeps Git Credential Manager from opening a sign-in dialog.

If you use Git Credential Manager and see preparation hang, check whether the runner is older than v2.1.229. On a newer version the credential still has to work without interaction, because there's no dialog to sign in through. Self-hosted environments are in public beta on Team and Enterprise plans.